A scheduled or headless agent has nobody to click Allow, so a Claude Managed Agents session that pauses for approval there would stay parked forever. For such deployments, the README of the assistant-ui quickstart in Anthropic's claude-quickstarts repository recommends `always_allow` or switching bash off. Its rule is to choose the permission policy by surface, and the browser chat, where a person is present at the keyboard, is the setting that suits `always_ask`.